Federal money is not always the best match for a small organization. According to `opportunity_sources.md`, a reference file in Anthropic's grant-rfp-writer skill (Small Business plugin), a frequently better fit comes from smaller and less competitive state and municipal portals. For local giving programs, which the file says often depend on relationships rather than competition, it points to corporate and community foundations.